The runbook at an aquarium-supply retailer has one line under "key shut-off": everything in Claude becomes unreadable. A developer revising it remembers that staff were chatting with Claude and searching their history long before the company supplied a key.

The line overstates things. On Claude Enterprise, customer-managed encryption keys (CMEK) put data under the organization's key, and the key takes effect up to a day after it's added. Two older kinds of data sit outside it:

- Existing data written before the key takes effect is encrypted with Anthropic's key.
- Content indexed for search before that point stays under Anthropic's key until the content is updated or deleted.

Revoking the organization's key doesn't lock those earlier search indexes. The developer rewrites the entry to separate material from before and after the key took effect.